Approving or denying a tool call, returning a tool's result, returning a custom tool's result and asking the agent to stop all remain valid submissions after a Claude Managed Agents session has paused at its spending cap. Not one of them gets the paused work going again; that takes raising or removing the budget. The matching types are `user.tool_confirmation`, `user.tool_result`, `user.custom_tool_result` and `user.interrupt`, known together as the settle events.